Brackets in an Anthropic Sandbox Runtime (srt) glob pattern define a character set, and whatever stands between them is a member, even `*` or `?`: `[*]` matches a `*` in a name. Some brackets spell no set, either because a range in them runs backwards (`[user-id]`, `backup[2024-01-15]`) or because they are empty (`list[].ts`). On every platform srt reads those as literal text, while the remainder of the entry is still a pattern, as in `app/**/[user-id]/*.env`.